An audit record of a paused or denied tool call in Claude Managed Agents can store why the server, under the `auto` permission policy, arrived at that outcome. Your client can also choose a code path from the same value, treating `high_risk` differently from `indeterminate`. End users should not see it, because it is not message text. The value is the `reason_code`, found in the nested `evaluated_permission` object of the event's `evaluation`.